**Q: I'm new to the Extend plugin for Claude. If I start a job by mistake, I believe there are tools for stopping it and for cleaning up afterward. Is that right?**

That's right. Extend's tool names call these jobs runs, and the plugin lists tools for both cancelling and deleting them. The four cancel tools are `cancel_classify_run`, `cancel_extract_run`, `cancel_split_run` and `cancel_workflow_run`. For deletion, six tools cover runs: `delete_classify_run`, `delete_edit_run`, `delete_extract_run`, `delete_parse_run`, `delete_split_run` and `delete_workflow_run`. A seventh, `delete_file`, covers files. Classify, extract, split and workflow runs appear in both groups, while edit runs and parse runs appear among the delete tools through `delete_edit_run` and `delete_parse_run`.